`desktopHome` set to `off` in Claude Desktop turns off both chat and Claude Cowork and leaves Claude Code. The setting is one of the admin controls for unified Claude, which combines chat and Cowork in one message box, and it can be delivered through MDM (mobile device management) or a bootstrap server. Its `off` value removes both of those experiences, not Cowork alone.